Searching the text of the files in a Claude Managed Agents memory store (public beta, documents that persist across sessions) needs a listing that carries their contents. An ordinary listing does not, since it defaults to the metadata-only `"basic"` view. This Python SDK loop prints the paths of memories that mention tabs:

```python
for m in client.beta.memory_stores.memories.list(store.id, path_prefix="/preferences/", view="full"):
    if m.type == "memory" and "tabs" in m.content:
        print(m.path)
```

The setting that brings `content` into the results of `memories.list` is `view="full"`.